SignalWire is the name of a plugin in the Claude marketplace, listed at claude.com/marketplace/plugins/signalwire. Its stated job is building SignalWire applications, and the listing names four kinds: voice, messaging, video, and AI agent applications. The plugin shares its name with SignalWire itself, the technology those applications are built with.